**Reaching local folders and continuing elsewhere**

For Claude to use a member's local folders, applications, or local MCP servers, the member links the computer through the Claude desktop app. Linking is a choice, not a requirement, and the organization's device policies apply to it, along with the Computer access setting where web, mobile, and scheduled tasks are concerned. A task begun on the desktop can also be resumed from web or mobile. Both capabilities are part of the unified Claude experience (Chat and Cowork unified) on Claude Enterprise.